Going from a standard cURL call to one that uses a beta feature of the Claude Messages API raises the header count from three to four. Content type, API key and API version stay as they were. Refusal fallbacks are one case: on Claude Fable 5.2 this beta lets another model take over when safety classifiers decline a request. The array form of `fallbacks` accepts `server-side-fallback-2026-06-01` or `server-side-fallback-2026-07-01`, the scalar form `"default"` needs the latter, and any other `server-side-fallback-*` value returns a 400. The fourth line is `anthropic-beta`:

```bash
-H "Content-Type: application/json" \
-H "x-api-key: $ANTHROPIC_API_KEY" \
-H "anthropic-version: 2026-10-21" \
-H "anthropic-beta: server-side-fallback-2026-07-01"
```